A systems administrator finishes pointing his self-hosted runners at a new proxy that adds saved credentials to Claude Code sessions' requests. Requests come back with a 403 or a 503, and he starts rereading his configuration files.

One cause to check is at the organization level. The self-hosted Agent Proxy, which is in public beta and needs Claude Tag set up, isn't available with restricted compliance settings. When an organization's compliance settings block the proxy, requests fail with a 403 or a 503.

The restricted settings are HIPAA enabled, customer-managed encryption keys (CMEK), and FERPA settings, which Claude for Teachers organizations have. The availability limits of self-hosted environments also apply, including for Zero Data Retention. If his organization's settings are what blocks the proxy, the step to take is to contact the organization's Anthropic account team.